**Questions and answers: keeping track of work in Claude Managed Agents**

These answers cover how a developer sets a standard for, waits on and reviews agent work in Claude Managed Agents, as Anthropic described it on May 6, 2026, when the outcomes and multiagent orchestration features reached public beta.

*How does a developer tell an agent what a good result is?*
The outcomes feature handles this. The developer writes a rubric, which is a description of what success looks like for the job.

*Who decides whether the rubric has been met?*
A separate grader checks the agent's output against the rubric. It does this in its own context window rather than in the working agent's.

*What happens when the output falls short?*
The grader says what needs to change, and the agent takes another pass.

*How does the developer find out that the run has finished?*
Claude Managed Agents supports webhooks. A developer can define an outcome, leave the agent to run, and receive a notification when it is done.

*When several agents share a job, where do they work?*
Multiagent orchestration is the feature in which a lead agent delegates pieces of a job to specialist agents. Those specialists run in parallel and use a shared filesystem.

*Is it possible to tell the specialists' contributions apart afterward?*
Yes. The Claude Console lets a developer trace which agent did what.